Before a planning meeting, the architect of a theater box-office chatbot needs two answers: which interface lets long conversations be summarized without losing recent reasoning, and whether any cloud offers it beyond beta. The capability is Claude's compaction and preserved thinking, in which an API-written summary replaces early messages while thinking blocks in the turns kept afterward remain valid.

The interface is the Messages API, the only API listed for the feature. The status is Beta everywhere it is offered: the Claude API, Claude Models on Google Cloud (Google managed), Microsoft Foundry hosted on Anthropic, Microsoft Foundry hosted on Azure, Amazon Bedrock and Claude Platform on AWS. Switching clouds therefore does not change the status, although it does change which models are supported. Requests need the `compact-2026-09-04` beta header.